**Where to send a JSON body meant for Claude**

A developer has prepared this JSON for Claude Opus 5.6, whose model ID is `claude-opus-5-6`:

```json
{
  "model": "claude-opus-5-6",
  "max_tokens": 1024,
  "messages": [{"role": "user", "content": "Hello, Claude"}]
}
```

In cURL it travels as the argument of `-d`. It is accompanied by `content-type: application/json`, by the version header `anthropic-version: 2026-10-21`, and by an `Authorization` header. The destination for all of this is `https://api.anthropic.com/v1/messages`, the endpoint of the Messages API on Claude Platform.